The `_ga` suffix separates the two blanket actions that can appear on an `organization` permission of a Claude Enterprise custom role. `capability_access_all` grants every product feature. `capability_access_all_ga` grants only the stable ones, where stable means not labeled beta or research preview. The exclusions are identical for both: neither confers model access, admin-panel permissions whose names start with `permission_`, or `inference_hooks_inspection`. A role holds `inference_hooks_inspection` only through a permission row that names it.